Background mode for computer use lets Claude operate Mac apps while the user works in another window, and its availability has several conditions. As announced on September 2, 2026, it is in beta, it runs in the Claude Desktop app on macOS, and it is offered to individual accounts on Pro and Max plans.